**Does the inference provider matter to my agent definitions?**

*I write agents, and another team chose the inference provider for our self-hosted Claude Managed Agents server. I've treated that as an infrastructure detail. Can I keep ignoring it?*

It's worth knowing which provider they picked, because it reaches into your work in two places. Some fields of an agent definition depend on the inference provider, and so does the set of web tools that exist on the server.

Ask the same team about two server settings. Web tools have to be turned on before agents can search or fetch. And if your agents hand work to other agents through multiagent orchestration, the server's settings can limit dynamic workflows or turn them off.